**Q: Day first or month first? How does Anthropic's Small Business plugin write dates?**

That depends on where the date appears. In prose, the plugin's currency and locale rule has skills follow the convention of the owner's country: "14 March" for most of the world and "March 14" for the US. Filenames do not vary by country at all. There the rule keeps dates in ISO format, `YYYY-MM-DD`, everywhere. An owner in the UK and an owner in the US would therefore read the same day written differently in the sentences of a report, while a date in the report's filename would take the same year-month-day shape for both.